**Decision guide: audit log export, data export or Compliance API?**

A Claude Enterprise organization can get records of its activity from three places, and each holds different things. First confirm the plan: audit logs exist only for Enterprise organizations.

| What you want | Where to get it |
|---|---|
| A record of events, with chats and projects identified by unique identifier | Audit log export ("Export logs" button) |
| What people typed in chats and what Claude answered | Data export, run by a Primary Owner |
| Audit log events when the organization uses customer-managed encryption keys | Compliance API |
| Activity on the new version of projects (beta) | Compliance API activity feed |
| New API keys, or saves of Claude Desktop configuration and permission policies, for Claude Desktop on a third-party provider (3P) | Compliance API Activity Feed |

**Conversation text.** Audit logs carry neither the titles nor the content of chats and projects, just their unique identifiers. Chat inputs and outputs come from data exports, which Primary Owners perform.

**Customer-managed encryption keys.** With these keys on an Enterprise plan, the "Export logs" button can't export data, so the Compliance API is the route to audit log events.

**Beta projects.** The audit log export omits the new version of projects and any changes to its setting. In the Compliance API activity feed, projects on the new version appear under the same events as classic projects.

**Claude Desktop on 3P.** When the organization runs Claude Desktop on a third-party provider and manages it from the Enterprise Admin Console, its exported file skips some administrator changes, including those in the table's last row. The Activity Feed records them only from the moment the Primary Owner turns on the Compliance API switch.